A support engineer is happy to let an agent work unattended but uneasy about it messaging colleagues in her name. Two engineers in Anthropic's August 7, 2026 article "Running auto mode in production" drew a similar line in Claude Code's auto mode, the setting where a classifier evaluates each action in place of manual approval. Evan Magnussen, platform engineering manager at Garner Health, configured auto mode not to approve actions like sending Slack messages or emails. "I personally don't like Claude to just act on my behalf when I'm communicating with another person," he said. The article noted that this mirrors Kai Zhou, a staff software engineer at Nuro. Zhou switches back to interactive mode for work that touches other teams, such as Pull Request reviews done on his behalf, and checks each one before it goes out.